A developer may want their own code to choose the moment when a Claude conversation gets summarized. On the Claude API, a single request does this: it carries a parameter named `compaction`, and what comes back from Claude is a summary where a reply would normally be. This application-triggered summarization is called on-demand compaction, and it is currently in beta.